# Worked example: joining a bootstrap server without MDM in Claude Desktop on 3P

Priya's company uses Claude Desktop on third-party (3P), which is Claude Desktop in third-party inference mode. It has no MDM, but it operates a bootstrap server: an HTTPS endpoint that returns each user's configuration at sign-in. Her administrator sends her a small configuration file that holds only the bootstrap keys, which are `bootstrapUrl` and optionally `bootstrapOidc` or request headers.

**Reaching the window.** Priya launches the app on her Windows laptop without signing in or creating an Anthropic account. She opens the application menu ☰ at the top-left of the login screen, which Linux (beta) also uses; a Mac user would look in the menu bar. She selects **Help → Troubleshooting → Enable Developer Mode** and then **Developer → Configure Third-Party Inference…**.

**Loading the file.** Instead of typing provider, endpoint and credential values, she loads the file with **Import configuration**. The bootstrap server supplies everything else after she signs in.

**Knowing the scope.** A configuration entered in this window is written to the application's local config file. It applies to one device and one user account, and the same window can edit it at any time. If Priya wants standard Claude Desktop again, she chooses the Anthropic sign-in option on the sign-in screen.

**Checking the result.** She goes to **Help → Troubleshooting → Generate Diagnostic Report** and clicks **Export to file**. In the saved `.zip`, `deployment-mode.txt` tells her whether the app runs in third-party mode, and `provider-status.txt` tells her whether the provider settings are complete and valid. `managed-config.txt` names where the configuration was read from and lists each key's configured or default value, with secrets redacted and unparsable items under `Parse errors`.